**Q: I've used the Claude in Slack bot for ages. Today I mentioned it and got a notice that it's retired. Is Claude gone from Slack for good?**

Claude is still available in Slack through Claude Tag. The notice that the legacy Claude in Slack bot is retired tells you something specific about your channel: it still uses the **Legacy (disabled)** version. Fixing that needs your Claude admin, the person who manages your organization's Claude account at claude.ai, who often isn't the Slack administrator. Let them know which channel showed the retirement notice. When Claude Tag is on for a channel and Claude is a member, a mention of `@Claude` gets a reaction and a reply.